**Q: A subagent's call popped up on the primary stream, but the result the server wrote for it never showed there. Did it get lost?**

Look at the subagent's stream. In a multi-thread Claude Managed Agents session (beta) with async tools, the two events go to different places. A subagent's call that waits on you, meaning it needs your answer, reaches the primary thread's stream immediately. A result that the server writes for that call appears on the subagent's own stream. Error results are partly an exception: when the server closes the call or you deny it, a copy of the error result also shows on the primary stream, although a call from an archived subagent thread might get no copy.